**Q:** Something surprised me today. Claude Code retried a `curl` command outside the Bash sandbox and never asked me first. I thought leaving the sandbox always needed my approval?

**A:** Some unsandboxed commands can skip approval, so check whether your permission rules include an allow rule such as this one:

```
Bash(curl *)
```

With Bash sandboxing on, unsandboxed retries that match an allow rule can run without asking you. The same goes for matching excluded commands, which are commands you exclude from the sandbox. Other examples that can skip approval are read-only excluded commands and, in the `acceptEdits` permission mode, excluded filesystem commands such as `mkdir` and `touch`. For unsandboxed commands that do need approval, your permission mode decides what happens.